Two sisters compare screens over dinner. One is an architect who uses her firm's Team plan, and the other is a graduate student with an individual Pro plan. Both have opened Settings to pick a model for Claude Duet, and the lists in front of them don't match. The student asks whether one of their accounts is broken.

A mismatch like this fits what Anthropic announced. The Claude changelog entry dated December 21, 2026 states: "The models you see depend on your plan and your organization's settings." The sisters are on different plans, which is one thing that shapes the list, and the architect's options also depend on her organization's settings. On a Team plan, those settings also determine whether she can choose a model and effort level for Claude Duet at all.